**Q: My understanding is that Claude artifacts are static once they're generated, so any "smart" behavior has to be hard-coded. Is that right?**

That's not the case. An artifact, the interactive app Claude builds for you in conversation, can call Claude directly rather than only displaying static content. This lets the app analyze what you've saved, generate personalized suggestions, write custom text, or respond to what you're doing in it. A bucket list artifact, for instance, can send your saved experiences to Claude and get back a fresh recommendation that fits the patterns in your choices. To get this behavior, ask Claude to "embed AI in the app" or "have the app call Claude."